The retirement of Claude Sonnet 4 and Claude Opus 4 took effect on June 15, 2026, and from then on every Claude API request to either model returned an error. Anthropic recommended one upgrade for each:

| Retired model | Model ID | Recommended upgrade |
|---|---|---|
| Claude Sonnet 4 | `claude-sonnet-4-20250514` | Claude Sonnet 4.6 |
| Claude Opus 4 | `claude-opus-4-20250514` | Claude Opus 4.8 |